**Being asked once per new artifact**

Outside `bypassPermissions` mode, Claude Code sometimes stops for approval the first time each artifact (a live claude.ai page built from the session) is published, with auto mode handing that review to the classifier. Two situations produce this first-publish check. In one, you did not type the prompt that started the turn, because a session-scoped scheduled task firing in your session started it. In the other, the session is in plan mode.